**How to annotate a mockup in html-plan**

This procedure adds a numbered marker, called a pin, to a `doc-mock`, the html-plan element that frames real HTML.

```html
<doc-mock frame="none" w="440"><template>
<div class="ui">
  <div class="ft"><span class="btn pri">Send</span><span class="btn" data-ref="later">Send later ▾</span></div>
</div></template>
  <doc-pin ref="later" title="New button">Send is unchanged.</doc-pin>
</doc-mock>
```

1. Write the markup inside `<template>` and pick a frame from `none|browser|phone|desktop|terminal`. Here `w="440"` is the design width, so the mock renders at that width in a shadow root and then scales down to the column. An `h` value would clip the height, `url` and `title` would fill the chrome, and `label` and `caption` would add text above and below.
2. Style it inline or with a `<style>` in the template. When several mocks depict the same app, put the CSS in a single page-level `<style data-mock-shared>…</style>`.
3. Name the element that matters with `data-ref="later"`, which makes it a comment target.
4. Add a `doc-pin` whose `ref` matches that name, and a numbered pin appears on the element's corner. Adjust it with `anchor="tr|tl|br|bl|r|l|c"` and `offset="dx,dy"`, and give pins on neighbouring elements different anchors. To place a pin where there is no element, use `at="x%,y%"`.
5. Put the point in the `title`, in a few words. The one-sentence body is optional.

A pin only describes. The reader taps the number and reads it, and comments go on the mockup rather than the pin. Commenting needs no further markup: everything visible on an html-plan page is a comment target, including claims, code lines, call rows, arrows, `data-ref` elements, quotes, notes and list items.